**Is polling the only way to learn that an organization was linked or deleted?**

*I assumed the Compliance API just gives a snapshot of organizations and that I'd have to diff it myself. Are there events?*

There are. The Activity Feed surfaces organization-membership events through four activity types:

- `org_parent_join_proposal_created`
- `org_join_proposal_decided`
- `org_deletion_requested`
- `org_deleted_via_bulk`

Diffing snapshots is also a valid method. Relist List organizations (`GET /v1/compliance/organizations`) periodically and compare each pass with the previous one. On every pass, follow the `next_page` token through all pages, sending it back as the `page` query parameter while `has_more` is `true`. A pass that stops at the first page can make organizations on later pages look as though they had left.